A beekeeping-supply store runs its web shop on a small codebase. Its developer has one saved agent that critiques pull requests and another that writes tests, and he pastes work between them by hand. He wants a single agent on top that sends each job to the right helper.

Claude Managed Agents (beta, header `managed-agents-2026-04-01`) handles this with subagents, which are agents that a lead agent delegates tasks to. The setup has two parts. First, when defining the lead, he lists both helpers in `subagents.predefined_agents` inside a `multiagent` block of type `multiagent_20261001`. Second, the lead's system prompt says who receives what. Anthropic's example agent, named "Engineering Lead", uses this prompt:

```text
You coordinate engineering work. Delegate code review to the reviewer agent and test writing to the test agent.
```

The list makes the specialists callable, and the lead determines when to call them. Amazon Bedrock does not offer the `multiagent_20261001` type; there the block takes only `coordinator`.